# Decision guide: stop, answer, or keep reading a Managed Agents event stream

A program that reads a session's event stream from a self-hosted Claude Managed Agents server decides at each event whether its turn is over. The event's `type`, and for idle events its `stop_reason.type`, settle the choice.

| Event | Condition | What the loop does |
| --- | --- | --- |
| `session.status_terminated` | Always | Stop |
| `session.status_idle` | `stop_reason.type` is not `requires_action` | Stop |
| `session.status_idle` | `requires_action`, for a custom tool call or a confirmation request | Answer from your code |
| `session.status_idle` | `requires_action`, for a worker-run tool | Keep reading |
| `session.error` | Always | Report the message and keep reading |

**The two kinds of pause.** The value `requires_action` says that the session is held up by a tool call, and the kind of call determines who ends the hold. A custom tool call and a request to confirm a tool call both depend on your code alone. A worker-run tool such as `bash` is different: it pauses the session only when roughly 3 minutes pass with no worker taking the call. That pause ends when a worker returns the result, so your part is to hold the stream open.

**Why an error doesn't end the loop.** A failed model call can be retried by the server, which may then complete the turn. Leaving at the first `session.error` could lose that reply. The event's `error` field may be empty, so guard the read. These Python SDK branches sit inside `for event in stream`:

```python
match event.type:
    case "session.error":
        error_message = event.error.message if event.error else "unknown"
        print(f"\n[Error: {error_message}]")
    case "session.status_idle":
        if event.stop_reason.type != "requires_action":
            break
    case "session.status_terminated":
        break
```